**Our automation opens pull requests, some through a bot and some through a regular user account. Surely Claude Approvals never counts those as approvers?**

It can count both, under different terms. A bot author counts without approving only in a `seats` set that includes it, on a pull request that it opened and whose latest commit it pushed.

A machine user, meaning an agent that works under a user account other than `claude`, can count just as a person does. It can even be the one person required for a protected file, which is a file that controls how pull requests are reviewed.

To prevent that, take its login out of the rule's set, as in `[humans, "!acme-ci"]`. For protected files, put that set in a rule whose `paths` name them, marked `nested: inherit`.